One call sometimes needs a tighter deadline than the rest of a Ruby application's Claude API traffic. The Anthropic Ruby SDK handles that per request: add a `request_options` hash to the call and put the number of seconds under `timeout`. By default the SDK retries a request that times out, and it signals a timeout with `Anthropic::Errors::APITimeoutError`.

```ruby
anthropic = Anthropic::Client.new
message = anthropic.messages.create(
  max_tokens: 1024,
  messages: [{role: "user", content: "Say hello there!"}],
  model: :"claude-opus-5-6",
  request_options: {timeout: 5} # seconds, this call only
)
```